An IT administrator, Jonas, fields a ticket from an engineer who watched a colleague at another company hand tasks to Claude that run on remote machines. The engineer tried the same terminal command at work and could not get it going.

Jonas checks the organization's Claude settings, because two of them block Claude Code cloud sessions, the feature that runs Claude Code on cloud infrastructure. An organization with Zero Data Retention enabled can't use `/web-setup`, the Claude Code CLI command that connects GitHub from the terminal, or any other cloud session features. An organization that uses customer-managed encryption keys (CMEK) can't start cloud sessions either.

If either applies, the engineer's setup is not at fault. A local Claude Code session, where the code runs on the engineer's own machine, is the other way to run Claude Code.